Has the marketplace seen the commit that was just pushed? Comparing the pushed SHA with the commit last read by the marketplace's synchronization answers that question for a Claude Enterprise organization. A match does not show that members are being served versions from that commit, because the two are not necessarily the same. Unsynchronized marketplaces have nothing to compare and report `null`. The Plugins API field is `last_sync_read_sha`.